A consultant works for two companies at once. One gave him an Outlook address, the other a Gmail address, and he also has a personal Gmail account and keeps his meetings in Google Calendar. Jumping among them eats his mornings.

According to its Claude marketplace listing, the Superhuman Mail plugin lets users build workflows across Gmail, Outlook and Google Calendar, and manage multiple Gmail and Outlook accounts, "all from Claude." That covers each of the services he uses and the fact that he has more than one account. The listing shows how an account is added with a plain request typed to Claude: "add maya@acme.xyz to Superhuman Mail". Among the plugin's tools is `list_accounts`. He would start from the "Add to Claude" link at claude.com/marketplace/plugins/superhuman-mail.